**Depth, concurrency, and spend limits for subagents (Claude Agent SDK)**

The depth, concurrency, and spend limits are set on a Claude Agent SDK query, and they bound how much subagents can add to `total_cost_usd`. That field, found on the result message in both the TypeScript and Python SDKs, is the client-side cost estimate for the `query()` call. It counts subagent requests alongside the top-level agent loop, which is why subagent activity raises it.